`acknowledgement_version_label` is an optional string field on the Compliance API activity `org_hipaa_full_configuration_enabled`, returned by `GET /v1/compliance/activities`. It holds the version label of the acknowledgement text that the administrator was shown and agreed to while enabling the unified HIPAA configuration, which extends the HIPAA configuration to unified Claude, Claude Code cloud sessions and other cloud features. If Anthropic enabled the configuration, the field is absent.